`claude-fable-5-2` and `claude-mythos-5-2` are the Claude API IDs of two models that differ in who may use them rather than in what they can do. The first, Claude Fable 5.2, is open to all customers on the Claude API. The second, Claude Mythos 5.2, matches its capabilities and is offered to organizations that Anthropic has verified through its verification programs. The Cyber Verification Program is one such program.